Comparing the law of more than three jurisdictions is a job that Claude is told to refer to AI Jurisdictional Surveys on Westlaw rather than to Westlaw Deep Research. A question about foreign or non-U.S. law is likewise redirected, either to Westlaw International or to a national edition like Westlaw Canada or Westlaw UK. Both referrals are instructions in `cocounsel-legal:deep-research`, the research skill shipped with the CoCounsel Legal plugin.